**New admin here. What does "scope" mean in the Claude Tag settings, and why can't I find the per-channel switches a colleague described?**

A scope is a channel, a workspace, or your whole organization. Each one has its own page under **Claude's access > Channels**, and the **Slack** page in that list holds the settings for the whole organization.

For the missing switches, look at the **Slack** page's **General** tab. If it shows **Respond in channels** rather than **Respond in all channels**, your organization has a single on-or-off switch in place of the per-scope switches and version settings. The other controls over where Claude Tag operates, such as removing it from a channel, work the same way under either setup.